"Where is this setting, anyway?" A drone-mapping company wants its Claude API keys to work only from its own servers and its employees to use Claude only from company networks. The platform lead has clicked through several menus without luck.

The feature is IP allowlisting, in beta, and its location depends on the type of organization:

- **Claude Platform:** the Security page in the Claude Console, at `platform.claude.com/settings/security`
- **Claude Enterprise:** **Organization and access** under **Organization settings** in claude.ai, at `claude.ai/admin-settings/organization#ip-allowlist`

A Claude Enterprise organization has its own allowlist, so this company sets up the servers' ranges on the Console's Security page and the employees' networks in claude.ai. An admin or owner can configure the list in general, but in Claude Enterprise it takes an owner or primary owner. Each page has the **IP allowlist** toggle.